**Quick check before I draw up our architecture doc: is Okta on the list of identity providers for Claude API federation, and what kind of Okta identity gets federated?**

Okta is supported as an identity provider for Workload Identity Federation (WIF) on Claude Platform. The identities that it federates to the Claude API are Okta service application identities, so your diagram should show a service application as the thing being federated. WIF is the mechanism that lets workloads authenticate to the Claude API with short-lived identity tokens issued by your own identity provider, and Okta fills the provider role here. For the setup steps, use the guide titled "Use WIF with Okta".